Transcript-analysis sessions at a market-research agency grew so big that an operator raised two size caps after the upgrade. With a return to the older version planned, those big sessions are at risk.

On self-hosted Claude Managed Agents, a session that has outgrown the old release's limits ends permanently at its next turn. The rollback uses the configuration files from before the upgrade, which don't contain the raised values. If `limits.max_event_read_bytes` or `limits.max_model_request_bytes` was raised, copy the value into the old release's files.

The target version decides whether to do this at all. Releases 0.16.x and earlier don't start with either setting, so skip the copy when returning to one of them. The server's current memory limit is carried over separately, for the same reason.